`incognitoChatsEnabled` arrived in Claude Desktop v20.10192.0 (2026-12-29) for third-party (3P) deployments, off by default. Setting it to `true` let users start chats that stayed out of their history, memory, search, and the organization's telemetry. On the user's computer, Claude deleted these chats when it quit or, after a crash, when it next started. The model provider still got what users sent in them.